Writing the help article for a landscaping company's quoting tool, a product manager needs one answer: who can get at the garden photos and plans that staff hand to the agent?

The tool sits on a self-hosted Claude Managed Agents server and uses the Files API, the preview feature for uploading images and documents once and reusing them by ID. Reach depends on the role:

| Caller | Files reached |
| --- | --- |
| Administrators | Every file |
| Server API key | Every file |
| `developer` role | Own uploads, and files of sessions that the person can read |
| `user` role | Own uploads, and files of sessions that the person can read |

An estimator with either of the last two roles therefore works with a limited set. Clients can list uploads, read their metadata and delete them, but they can't download an upload. A deployment with its own authorization service needs rules for the `file:` actions.